Consider a developer whose `curl` scripts for the Claude API have grown awkward: JSON bodies typed by hand, file text pasted into string fields, a separate tool for pulling values out of responses, and manual paging through list endpoints. Each of those jobs has a built-in answer in the `ant` CLI. Typed flags or YAML on stdin produce the body, `@path` brings in file contents, `--transform` selects response fields, and pagination of list endpoints happens without extra work.